Two friends record a gardening podcast in a kitchen where the refrigerator hums. One of them says "um" constantly, and both leave long silences while checking their notes. The Descript plugin for Claude has an audio cleanup feature that addresses all three problems. It removes filler words, it removes long pauses, and it reduces background noise with Studio Sound, the feature named for that job. The hosts can start from their episode file and describe the cleanup to Claude. One example prompt in the plugin's listing fits closely: "Remove the ums and long pauses, then cut this to 3 minutes." For the refrigerator hum, Studio Sound is described as reducing background noise rather than eliminating it.